Context that an agent needs can be supplied through skills, through file resources, or through the system prompt after a Messages API loop moves to the Claude Managed Agents beta. You also keep control of which model runs and what the system prompt says. Those two fields carry over unchanged, and their new location is the agent definition.